`modelcontextprotocol/transports-wg` is the GitHub repository of the Model Context Protocol (MCP) Transports Working Group. Two of its directories hold the group's written record. The `proposals` directory contains proposals and decision records, while the `meetings` directory contains meeting notes. They are at `https://github.com/modelcontextprotocol/transports-wg/tree/main/proposals` and `https://github.com/modelcontextprotocol/transports-wg/tree/main/meetings`.